**Questions and answers about Cotality's MCP server**

*Where is it found, and what is it for?*
It is listed in the Claude marketplace under the name Cotality, with the line "Access Cotality’s property and location intelligence". The server makes that intelligence available within Claude through a set of named tools.

*How does someone obtain access?*
The listing directs would-be users to Cotality itself. Its wording is "Contact support or Sales team for access."

*Can a property be looked up by its address?*
Yes, the tool `clip-find_property_by_address` is named for that job. It is one of two property lookup tools with the `clip-` prefix, and the second is `clip-find_property_by_clip`.

*Which risks have a tool of their own under the `hazard-` prefix?*
Seven risks do. Crime has `hazard-get_crime_risk`, earthquakes have `hazard-get_earthquake_risk`, fire has `hazard-get_fire_risk` and flooding has `hazard-get_flood_risk`. Hail, lightning and wind are covered by `hazard-get_hail_risk`, `hazard-get_lightning_risk` and `hazard-get_wind_risk`.

*Is every `hazard-` tool a risk tool?*
No, the prefix covers nine tools, and two of them are named for something other than a risk. Those two are `hazard-get_building_data` and `hazard-get_geocode`.

*Do all the tool names use the same verb?*
The two `clip-` lookup tools use "find" in their names, whereas all nine `hazard-` tools use "get".